**What to capture when extracting an Agent Skill**

Extracting an Agent Skill from a hands-on task, meaning a real task completed in conversation with an agent, calls for attention to four things:

- **Steps that worked:** the sequence of actions that led to success.
- **Corrections made:** places where the author steered the agent, for example "use library X instead of Y" or "check for edge case Z."
- **Input and output formats:** what the data looked like going in and coming out.
- **Context provided:** project-specific facts, conventions or constraints that the agent didn't already know.